A team that keeps its legal matters in HighQ and wants that context available inside its Claude workflows can find a plugin for the purpose on the Claude marketplace. The connection runs to matters the team already manages in HighQ. The plugin is itself named HighQ, and the tagline on its listing reads "Securely search your HighQ matter data".